**Which credential a Zoom Contact Center use case needs**

A chat, video or ZVA entry point in Zoom Contact Center calls for an `entryId`. A scheduled callback or a campaign/tag use case calls for an `apiKey`. An integration that depends on in-client app behavior has one more thing to verify, namely its Zoom App credentials and required scopes. This mapping comes from step 2, "Confirm Required Credentials", of the Zoom plugin's Contact Center Web preflight runbook in Anthropic's knowledge-work-plugins repository on GitHub.